Claude Code users already have Anthropic's Claude API reference skill bundled, but other environments that support Agent Skills can install it from GitHub. The installation runs through `npx`. The command points at the Anthropic skills repository and names the skill with `--skill`, as in `npx skills add https://github.com/anthropics/skills --skill claude-api`. What gets installed is the `claude-api` skill, which carries SDK documentation and best practices for building with the Claude API.